**Getting a teammate set up in Claude Code from your own usage**

A new teammate can get started quickly in Claude Code by pasting a markdown onboarding guide as their first message. Claude builds that guide by looking at the last 30 days of your sessions, the commands you ran and your MCP server usage. If you are a claude.ai subscriber on a Team or Enterprise plan, you can also receive a share link for teammates to open right in Claude Code. The command that does this is `/team-onboarding`.

```
/team-onboarding
```